**Which packages a plain JavaScript MCP server for Claude needs**

Writing an MCP server (a program that offers Claude tools) in plain JavaScript takes two packages in Claude's MCP server quickstart. One speaks the protocol: the MCP TypeScript SDK, usable without TypeScript. The other, `zod`, lets the SDK describe each tool's inputs. `npm install @modelcontextprotocol/sdk zod` fetches both. Checking with `npm ls --depth=0` gives output like this, showing the versions the quickstart was verified against:

```text
mcp-quickstart@1.0.0 /path/to/mcp-quickstart
+-- @modelcontextprotocol/sdk@1.30.1
`-- zod@4.6.5
```